"Find companies like my best customers" is the kind of request that starts from a set of reference companies or contacts and asks for similar ones. In the Lusha plugin from the Claude marketplace, such a search finds the similar companies or contacts and afterwards adds verified phone numbers to the results. The component that performs it is named `lookalike-prospect`.